Asking a Model Context Protocol (MCP) server what it supports takes no arguments beyond the metadata that every request carries in protocol version `2026-07-28`. The client below calls itself `example-client` at version `1.0.0`, declares the elicitation capability (gathering input from the user when the server asks for it), and puts all of this in `_meta`. Setting `method` to `server/discover` makes it a discovery request.

```json
{"jsonrpc": "2.0", "id": 1, "method": "server/discover", "params": {"_meta": {"io.modelcontextprotocol/protocolVersion": "2026-07-28", "io.modelcontextprotocol/clientInfo": {"name": "example-client", "version": "1.0.0"}, "io.modelcontextprotocol/clientCapabilities": {"elicitation": {}}}}}
```